Keeping an answer tied to retrieved material is the aim of two closing instructions in the basic prompt of the Claude Cookbook's retrieval augmented generation (RAG) guide from July 2, 2024. Claude is told it may deviate from the context only if it is 100% sure it already knows the answer, and that openers like "Here is the answer" should be avoided. Above these lines, the retrieved text sits inside `<documents>` tags and the question inside `<query>` tags.

```text
Please remain faithful to the underlying context, and only deviate from it if you are 100% sure that you know the answer already.
Answer the question now, and avoid providing preamble such as 'Here is the answer', etc
```